`resource_details` is an optional, nullable object on the `anthropic_access` activity returned by the Claude API endpoint `GET /v1/compliance/activities`. It names the resource that an Anthropic employee accessed, using two strings. `type` gives the kind of resource, for example "message", which means a Messages API request. `id` gives the identifier as the organization knows it, such as a tagged ID.

```json
"resource_details": {
  "type": "message",
  "id": "msg_01HX..."
}
```

Some records do not name a resource at all. More kinds will be added, so clients should accept any value in `type`.